**Q: I disconnected my Outlook.com account from Claude, so the permission I granted is completely gone now, correct?**

Not yet. When you disconnect a personal account from Claude's Microsoft 365 connector, the permission you gave Claude stays active in your Microsoft account. It remains until you remove it on Microsoft's side at https://account.microsoft.com/privacy/app-access. A full cleanup for a personal account therefore has two parts: disconnect the connector in Claude, then remove the permission at that address.

If your goal was only to limit what Claude does, disconnecting isn't the only option. You can keep the Microsoft 365 connector connected and block individual tools, such as email search.